Before planning on memory stores for a Claude Managed Agents self-hosted session, check the platform as well as the worker. Such a session normally lists `memory_store` entries in `resources` at creation, and the SDK's `EnvironmentWorker` (Python, TypeScript or Go) keeps a synced working copy in your sandbox. Having a supported SDK is not sufficient on two platforms where the capability is unavailable: Claude Models on Google Cloud (Anthropic managed) and Claude Platform on AWS.